A grant-writing assistant lets nonprofits attach years of past proposals before asking for a new draft. Its developer learns what a draft cost only when the invoice arrives, and she would like a number beforehand.

The Claude API can count a request's input tokens before the request is sent. In the Python SDK, she passes the same model, messages and system prompt to `client.messages.count_tokens`, then multiplies the count by the price per token:

```python
system = "You draft grant proposals."
messages = [{"role": "user", "content": past_proposals_text}]

count_response = client.messages.count_tokens(
    model="claude-opus-5-6",
    messages=messages,
    system=system
)

estimated_input_cost = count_response.input_tokens * 0.000004  # $4/1M tokens
print(f"Estimated input cost: ${estimated_input_cost:.4f}")
```

The factor 0.000004 is the input price of `claude-opus-5-6`, $4 per 1M tokens, expressed per token. A count of 50,000 tokens gives $0.20. That figure covers input only, so the tokens of the draft that Claude writes are not included.